**Q: I sent the pause request to our self-hosted Claude Managed Agents server and got back `"pausing"`, not `"paused"`. Did it fail?**

It didn't fail. The response to `POST /v1/agents/{agent_id}/pause` is the agent with a `status` object, and `pausing` is the state before `paused`. A shortened response looks like this:

```json
{
  "id": "agent_local_011CYm1BLqPXpQRk5khsSXrs",
  "type": "agent",
  "status": {
    "type": "pausing",
    "paused_reason": {
      "type": "manual",
      "paused_by": { "type": "api_actor", "api_key_id": "server" },
      "paused_at": "2026-11-30T19:47:31.371070Z"
    }
  }
}
```

The `paused_reason` object records the kind of pause (`manual` here), who set it, and when. Retrieve the agent repeatedly until `status.type` is `paused`, which usually happens within 30 seconds.